The `/fast` command in Claude Code toggles fast mode, which trades a higher cost per token for speed, and it saves the choice. Running it writes `fastMode: true` to your user settings file, `~/.claude/settings.json`. Running it a second time to turn fast mode off removes the key from that file. Two platforms are exceptions: on Google Cloud's Agent Platform and on Claude Models on Google Cloud (Anthropic managed), `/fast` doesn't write the key, and a `true` already saved there is ignored by Claude Code.